A freelancer making a gardening assistant scans Claude's wording for phrases like "let me check" to guess whether his code should run a lookup or show the reply to the customer. The guess often misfires.

The Claude Messages API states this directly in the response's `stop_reason` field. Its value is `tool_use` when Claude is requesting a tool call. In the Anthropic Python SDK, the check is a plain comparison:

```python
if response.stop_reason == "tool_use":
    print("Claude is asking for a tool")
else:
    print(f"Stop reason: {response.stop_reason}")
```

The weather example in the Claude Cookbook notebook "Extended thinking with tool use" shows both sides on Claude Sonnet 5.5 (`claude-sonnet-5-5`). The first response stopped with `tool_use`, so the code ran the weather tool. The follow-up response, which held the final answer, stopped with `end_turn`. Because the notebook loops with `while response.stop_reason == "tool_use":`, that value ended the tool loop.